Blast Radius, the Claude Code mod that pauses risky shell commands, handles migrations in two ways. For `manage.py migrate`, `db:migrate`, `alembic upgrade` and `prisma migrate`, it lists the pending migrations, which it gets from that tool's own status command. For any other `migrate` command, it has no such list to offer, and the pane shows only a note saying that it can't list the pending migrations for that tool.